`runner-scaffold.mjs`, used as an eval runner in the `/claude-api hillclimb` workflow for Claude-powered apps, covers two pre-round-1 checks without extra work. By default it asserts that request retries back off with jitter and are counted, not absorbed. It also asserts the served-model check, in which `model` is read from the response instead of the config. A runner supplied by the user comes with no such guarantee and has to be checked for both properties.